**Our books are in Xero. When Claude writes up the month-end close with Anthropic's Small Business plugin, is just putting "Xero" in the packet enough, or does it go into more detail?**

It goes further when the register was pieced together. The month-end-prep skill in Anthropic's Small Business plugin tells Claude to name the ledger in the close packet and, where that ledger's transaction register was assembled from parts, to say which parts. The skill's example handles Xero this way:

```
Reconciled: Xero (ledger: bills, invoices, and bank transactions), Shopify
(settlements), PayPal, Ramp (cards).
```

Here Xero is identified as the ledger, and bills, invoices and bank transactions are listed as the parts. If two ledgers are connected, Claude asks which one holds the books being closed and names it as the source of record.